# Questions and answers on Claude API 400, 404, 409, 413 and 429 errors

**My request got a 400. Is the JSON broken?**
It may be, since `invalid_request_error` indicates a fault in the request's format or content. A 400 has a second cause, though. The Claude API returns it when usage reaches a spend limit you configured for an organization or workspace. Limits on the Claude Code workspace are the exception and can produce a 429.

**Why do I see `invalid_request_error` with a status other than 400?**
The API might reuse that type for 4XX statuses that have no listed type of their own.

**What should I check after a 404?**
The type `not_found_error` means that the API could not locate the resource. Compare the endpoint path with the one you intended, then verify each resource ID in the request URL.

**How does a 409 differ from a 404?**
A 409 `conflict_error` is about a resource's present state. Typical causes are a concurrent modification or a duplicate of a value that has to be unique. Clear the conflict, then send the request again.

**Is there one size limit behind a 413?**
No. `request_too_large` means that you exceeded the permitted number of bytes, and the ceiling is defined per endpoint. Look up the maximum for the endpoint you called.

**My 429 has the code `schema_compilation_rate_limit_exceeded`. What ran out?**
Your organization's share of the time for compiling JSON output schemas, which structured outputs use, is exhausted. Try again later, or cut the number of different schemas you send.